**Our MCP helper lives at different paths on Windows and Mac. Do I need two separate server entries in Claude Desktop on 3P?**

No. One entry in `managedMcpServers`, the list of administrator-managed MCP servers, can carry a `platformOverrides` object with three children: `platformOverrides.win32` for Windows, `platformOverrides.darwin` for macOS and `platformOverrides.linux` for Linux. On the matching operating system, each setting placed there replaces the entry's own, and anything left out keeps the entry's value.

```json
"platformOverrides": {
  "win32": { "headersHelper": "C:\\Tools\\headers.exe" },
  "darwin": { "headersHelper": "/usr/local/bin/headers" }
}
```

Override `headersHelper` only if the entry itself sets it too. Lists and maps are replaced, not merged. A mistake under any one operating system drops the server on all of them, and older versions ignore `platformOverrides` and use the entry's values.